**Which Zoom OAuth credential stays on the server**

Of the two credentials that a Zoom OAuth app has, one must be kept secret and used only on the server side, while the other serves as a public identifier. The protected one is the Client Secret, and the public one is the Client ID. This distinction is drawn in the Zoom App Marketplace reference of the partner-built Zoom plugin for Claude, found in Anthropic's `knowledge-work-plugins` GitHub repository.